At a manufacturing plant, the Claude installer travels to the Ubuntu workstations through a file share that many staff can write to. The administrator verified it on her own computer, but that says nothing about the copy that arrives.

When other people can change the offline `.deb` of Claude Desktop on third-party (3P) on its way, she checks it again on the device. The method depends on the Ubuntu version:

* **Ubuntu 24.04 or later**: copy the signature (`.asc` file) and Anthropic's `key.asc` too, then repeat the `gpg` signature check and the `dpkg-deb` version and architecture check.
* **Ubuntu 22.04**: `gpg` is too old for that. Run `sha256sum` on the `.deb` on the computer that verified the signature and again on the device, and continue only if the results match.

She doesn't send the first checksum along with the file, because someone able to change the file could change that result too.